**When to resend the whole conversation to Claude**

Recovering an unfinished turn on a thread, with no resumption token to use, usually means putting the entire conversation into a new create request. One case avoids this: merely appending a `user` message. That exception ends if the append fails with `thread_not_found`, and then the complete conversation goes into a new create request as well. Claude Platform applies this rule to message threads used with the Resumable Messages beta.